**`CLAUDE_CODE_PROCESS_WRAPPER` and background service errors**

`CLAUDE_CODE_PROCESS_WRAPPER` names a launcher executable for Claude Code processes, and a fault in that launcher can keep a session from starting or reaching the background service, the process that hosts background sessions. Claude Code then shows this error:

```text
Couldn't reach the background service (...)
```

The parentheses hold the reason for the failure, and in this case the reason is the launcher problem itself.